Every tier recommendation in Anthropic's guide on Zero Trust for AI agents is informed by one question, which readers are told to ask of any control the guide describes. The question is whether the control makes an attack impossible or only makes it tedious, which separates hard barriers from mere friction. The guide labels this design test "impossible, not tedious."